**Q: I've never built anything on Falcon Foundry. If I use the CrowdStrike Falcon Foundry plugin for Claude, do I have to set up the project myself and then ask for help with the code?**

No, the setup is part of what the plugin handles. The CrowdStrike Falcon Foundry plugin builds Falcon Foundry apps from a natural language prompt, so your starting point is a description of the app you want. From that description, Claude scaffolds the entire app with the Foundry CLI, the command-line tool for Foundry projects. It also imports OpenAPI specs, which are machine-readable descriptions of an API, to create the app's API integrations, and it models the schemas for the app's collections.